**Q: Where's the auth field in `mcp_servers`? I have an OAuth token for Asana and can't find a place for it in my Claude Managed Agents agent definition.**

There is no such field, by design. MCP (Model Context Protocol) servers expose standardized third-party capabilities, such as Asana, GitHub or Linear, and Managed Agents divides their configuration in two. At agent creation, `mcp_servers` declares which servers to connect to, using only `type`, `name` and `url`. The OAuth credentials go in a vault, a credential store that Anthropic manages on your behalf, which you attach with `vault_ids` when creating a session. Because of this split, an agent definition can be reused without carrying secrets. Your Asana token belongs in a vault.